To keep a sweep complete, its grid should cross every model the user can call with all applicable parameter dimensions, and Claude should not suggest cutting it down. The model question therefore concerns access, not preference: the three model families start out selected, and the user sees "deselect any model you don't have API access to" instead of "which do you want." These rules come from the pre-launch check-in of Anthropic's eval-audit-and-sweep workshop skill.